Photographers use an archive assistant that can permanently erase albums, and each erase should wait for the owner's yes. The Python developer tried inserting a "declined" result into the conversation, yet the album disappeared anyway.

For destructive tools on the Claude API, prefer the manual agentic loop, where your code executes each tool call, and check approval inline before calling the function. The beta tool runner executes functions automatically when Claude requests them.

If the runner is already in place, gating differs by SDK. In Python, `runner.append_messages(message, tool_results)` does not stop the function. Leaving the loop with `break` does, but the call stays pending, so call `runner.close()` first:

```python
for message in runner:
    if not owner_approves(message):  # the app's own check
        runner.close()
        break
```

Other SDKs behave differently. In TypeScript, `runner.pushMessages(...)` stops the function only if you push a `tool_result` for every call along with the assistant turn.